One company runs a customer-facing banking FAQ bot and an internal script that tags old support emails, both on Claude Opus 4.8. The script keeps eating the prioritized capacity meant for customers, and the developer has resorted to running it only at night.

The Messages API `service_tier` parameter controls which service tiers a request may use. It takes two values. `"auto"`, the default, uses Priority Tier capacity if available and falls back to other capacity if not. `"standard_only"` uses only standard tier capacity, preserving the Priority Tier allowance. The script should send the latter, shown in the Python SDK:

```python
client = anthropic.Anthropic()

message = client.messages.create(
    model="claude-opus-4-8",
    max_tokens=1024,
    messages=[{"role": "user", "content": "Tag this email: my card arrived late."}],
    service_tier="standard_only",
)
```

The bot stays on `"auto"`. Service tiers are legacy, and Priority Tier requires an existing commitment, which is no longer sold.